Two runs of an antique-appraisal agent used nearly the same number of tokens, yet one cost more. Its developer knows that the pricier run spent longer looking things up online and wants to learn which lookups added to the cost.

In Claude Managed Agents (beta), the session's `usage.server_tool_use` object counts server-executed tool requests for pricing:

```json
"server_tool_use": {
  "web_search_requests": 3,
  "web_fetch_requests": 0
}
```

Each web search request is priced into the session's list cost, so compare `web_search_requests` across the two runs. Web fetch requests carry no per-request charge and are not metered, which is why `web_fetch_requests` reads `0`. That zero says nothing about how many pages the agent fetched. To see fetches, a Developer or Admin can open the session viewer in the Claude Console, whose transcript shows tool calls with their inputs and results.